Three teams at an event-ticketing company share one Anthropic organization: refunds, venue support and fraud review. Each runs its own service on Claude Managed Agents (beta), and the platform lead wants to know how many calls each may make per minute.

The limits are requests per minute (RPM), and their scope is the organization, so the three services draw on the same allowance:

| Endpoint group | RPM per organization |
|---|---|
| Create operations on Agents, Sessions and Vaults | 300 |
| All other operations on Agents, Sessions and Vaults | 600 |
| All operations on Environments | 60 (at most 5 concurrent) |

A `sessions.create` call falls in the 300 RPM group, while `sessions.list` or `vaults.retrieve` falls in the 600 RPM group. The lead divides these totals among the teams. Going over returns HTTP `429` with a `rate_limit_error`. Model inference inside sessions is counted elsewhere, against the organization's standard token limits.